Biomni is an AI agent that Stanford researchers built on the Claude Platform to automate complex biomedical workflows. Its range covers literature reviews, bioinformatics analysis and the design of wet-lab experimental protocols. Anthropic's customer case study about Biomni files it under the industries Life sciences and Beneficial Deployments, gives its company size as small, and places it in North America.